**Worked Example: Onboarding a New Advertiser with Quora Ads Optimizer**

Suppose a marketer is about to take on a new advertiser that has a Quora Ads account. The marketer has added Quora Ads Optimizer - Automations.app, a plugin from the Claude marketplace whose skills are named components for specific Quora Ads tasks. The sequence here is one illustrative way to combine four of those skills.

**Step 1: Audit the account.** Onboarding a new advertiser is one of the situations that `quora-ads-account-review` is meant to precede. The skill audits Quora Ads accounts, and it serves the same purpose ahead of a budget reallocation or a diagnosis of underperformance.

**Step 2: Plan the campaign.** With `quora-ads-campaign-plan`, the marketer works out campaign objectives, ad-set structure, budgets and measurement. This skill plans "without creating anything," so the step yields a plan and no campaign is created by it.

**Step 3: Pick the targeting.** The marketer now weighs Quora's Question Targeting, Topic Targeting and Keyword Targeting against one another. Choosing among those three is what `quora-ads-contextual-targeting` is for, and it also keeps contextual reach distinct from interest and history.

**Step 4: Prepare the ad concepts.** For the ads themselves, `quora-ads-creative-brief` drafts and reviews concepts in three formats: text, image and video. It does so by question intent and by verified landing-page claims. The marketer can use it to draft new concepts or to review ones the advertiser already has.